An online supermarket flyer needs tappable hotspots that stay put on any screen, so positions are stored as fractions of the page. The developer shrinks each 1075×1520 flyer to 924×1307 before sending it to a standard-tier Claude model, gets pixel positions back, and has three candidate sizes to divide by.

The right divisor is the width and height of the image actually sent, because Claude's coordinates for a pre-resized image are pixel positions in that image:

```python
x, y = 462, 653.5
print(x / 924, y / 1307)  # 0.5 0.5
```

Dividing by the original 1075×1520 is wrong and would place this center point near 0.43 on both axes. The padded size is wrong too: Claude pads to multiples of 28 pixels on the bottom and right, here 924×1316, and that margin holds no content. Claude works best with absolute pixel coordinates, so ask for those and normalize in code.